**A model that keeps its thinking can still miss**

Choosing a model that retains earlier thinking blocks, such as Claude Haiku 5.5, removes one cause of lost cache but leaves another. If request one has thinking enabled and request two has it disabled, or the reverse, the cached message history is invalid on the Claude API whichever model is in use. Block preservation varies by model, while the on/off toggle is a separate invalidator that applies to all of them. A changed top-level `output_config.effort` value belongs in the same category, because prompt caching handles it as it handles a change of thinking parameters.